When a Claude Enterprise organization keeps a log of the allow and deny verdicts its AI security server returns through Inference hooks, each entry needs a key that won't produce duplicates. Anthropic may resend a delivery once if the connection attempt fails, and the log should treat both attempts as one. Keying the verdict records on the value of the `webhook-id` header achieves that, since the retry repeats it while separate deliveries get distinct values.